**Making a Claude Code skill activate from the task at hand**

When a plugin skill should come into play because of task context, its author writes the trigger conditions into the `description` field of the YAML frontmatter in `SKILL.md`, alongside a `name` and a `version`:

```yaml
---
name: skill-name
description: Trigger conditions for this skill
version: 1.0.0
---
```

Anthropic's example-plugin README, part of the claude-plugins-official repository, presents this frontmatter as the template for what it terms a model-invoked skill.